**When a failed bulk deletion is only partly itemized in the audit log**

A bulk request to delete documents from a Claude project can fail while asking to delete more documents than the audit log records one by one. The Claude Compliance API feed (`GET /v1/compliance/activities`) notes that gap with two numbers: `audited_count` for documents given their own audit record, and `requested_count` for all documents the request asked to delete. The targeted project appears in `claude_project_id`. This record has the type `claude_project_document_bulk_deletion_audit_truncated`.